A mobile developer runs several Claude Code sessions and wants one project to turn away messages from the others. She typed `"reject"` in the project's settings file, and messages are now held for her approval instead.

The setting is `crossSessionInbound`, and its value must be `"accept"`, `"hold"`, or `"refuse"`. For an unrecognized value in a user, project, local, or `--settings` file, Claude Code v2.1.248 and later warns:

```text
"crossSessionInbound" must be one of "accept", "hold", "refuse"; received "reject". This value was ignored. While it is present, cross-session messages can be held for your approval. Set it to one of the values above.
```

She fixes it by setting one of the three valid values, here `"refuse"`, or by removing the key. Managed settings handle a bad value differently: Claude Code treats it as `refuse`.